**Q: After my bot invites somebody through the Claude Admin API, I want it to post a short confirmation and later check whether they joined. What do I get back to work with?**

In the Python SDK, the created invite has `id`, `email`, `status` and `expires_at`, enough to confirm the address and the expiry:

```python
import anthropic

client = anthropic.Anthropic()

invite = client.organization.invites.create(email="user@example.com", role="developer")
print(invite.id, invite.email, invite.status, invite.expires_at)

for item in client.organization.invites.list(limit=10):
    if item.id == invite.id:
        print(item.status)
```

For the later check, save the `id` and read `status`. The invite list mixes pending, accepted, and expired invites, so being on the list doesn't mean an invite is still open. By default, a Claude Console organization accepts only an `org:admin` access token for inviting, sent from `ANTHROPIC_AUTH_TOKEN` with `ANTHROPIC_API_KEY` unset.